**What Shift+Tab does on a Claude Code permission prompt**

Some Claude Code permission prompts include an option to allow the action for the rest of the session. Shift+Tab selects that option when the prompt has it and no comment field is open. While a comment field is open on a file permission prompt, the same key closes the field instead. Both behaviors come from one rebindable action in the `Confirmation` context of `~/.claude/keybindings.json`, called `confirm:cycleMode`.